A special education teacher has skimmed most of AI Fluency for pK–12 Educators on Claude Academy and is making a short study list before the end-of-course test. Her list covers the big ideas about AI but skips anything about handling information on students. That gap matters, because the course's final Course Quiz covers how to protect student data when using AI tools. She should add that topic to her review before starting. The same 8-question quiz also revisits what AI Fluency means, where generative AI falls short, and what each of the 4Ds looks like in everyday classroom and school scenarios.